**The context editing beta header**

`context-management-2025-06-27` is the value a Claude API request must carry as a beta header to use context editing. The feature is in beta and supports two kinds of clearing: tool results and thinking blocks. In the Python SDK, the header goes in the `betas` list:

```python
response = client.beta.messages.create(
    model="claude-opus-5-6",
    max_tokens=4096,
    messages=[{"role": "user", "content": "Search for recent developments in AI"}],
    tools=[{"type": "web_search_20250305", "name": "web_search"}],
    betas=["context-management-2025-06-27"],
    context_management={"edits": [{"type": "clear_tool_uses_20250919"}]},
)
```